**Q: Deal analysis at my firm drags on for weeks because the information is scattered across so many places. Would Claude shorten that?**

Due diligence and research is one of the common use cases for Claude for Financial Services. It synthesizes data from multiple sources to accelerate deal analysis from weeks to days. Model Context Protocol (MCP) connectors link Claude directly to financial data providers, so you can ask questions in natural language and get responses with source citations. Using those connectors requires valid licenses for your preferred providers. The product supports research and analysis on a deal; it is not built to give investment advice.